**Q: I see two DELETE routes in the Claude API for service account workspace membership, one starting from the workspace and one starting from the service account. Are these different operations?**

They mirror each other. In the beta organization API, the Remove Workspace From Service Account endpoint is:

```
DELETE /v1/organizations/service_accounts/{service_account_id}/workspaces/{workspace_id}
```

It is the mirror of this route:

```
DELETE /workspaces/{workspace_id}/service_accounts/{service_account_id}
```

Both remove a service account from a workspace. The first addresses the membership from the service-account side, so the service account ID comes first in the path, and the second addresses it from the workspace side. If your code is working through one service account's workspaces, the service-account form fits naturally. That form requires an OAuth access token with the `org:admin` scope and does not accept Admin API keys.